**Choosing between an image and a volume for a pre-warmed clone**

To let runners in a Claude Code self-hosted environment (public beta, Team and Enterprise plans) skip the cold clone, you can supply the clone in two ways. Building it into the runner image at `<base-dir>/<repo-owner>/<repo>` gives every new container a warm clone without reusing any disk. Keeping it on a persistent volume that `--base-dir` points at is meant for runners tied in advance to a single user's account, which confines the disk to that account. Such runners never take Claude Tag channel sessions, which rules the volume out for runners serving them. The flag that ties a runner to an account is `--lock-to-account`.